**Looking up manifest fields, sample manifests and CLI commands for MCP Bundles**

Developers who package a local MCP server as an `.mcpb` file for Claude Desktop find their reference material in one GitHub repository, https://github.com/modelcontextprotocol/mcpb. To check the commands of the MCPB command-line tool, they read the CLI documentation there. To see how real implementations write a manifest, they browse the `examples` directory. For the complete list of fields that `manifest.json` supports, the reference is the MCPB Manifest Spec.